**Q: anthropics/launch-your-agent takes no PRs, but I can still fork it and change it for my own use, right?**

Yes. Anthropic's launch-your-agent repository, a Claude Code skill for building agents on Claude Managed Agents, explicitly invites this in its CONTRIBUTING.md file: "Feel free to fork it and adapt it under the terms of the Apache 2.0 license." The condition on forking and adapting is that you follow the Apache 2.0 terms. Your changes would live in your own fork, because the same file says the repository is not maintained and accepts no external contributions, whether issues or pull requests.